**Q: Wealthbox and Zocks both show up in Claude for Financial Advisors. Aren't those two connectors basically feeding Claude the same thing?**

A: Anthropic describes them differently. A connector gives Claude access to an outside tool, and each of these two supplies its own kind of information. The Wealthbox connector links Claude to client records and meeting history, which power onboarding, meeting prep and follow-up. Zocks is the AI meeting assistant for financial advisors, and its connector brings Claude the client intelligence that Zocks captures from every conversation: profiles, goals, life events and commitments. In short, Wealthbox supplies the records and the history of meetings, while Zocks supplies what it has captured from client conversations.